A volunteer treasurer for a water and sanitation nonprofit based in a low-income country is drafting next year's budget. He needs to know whether his organization would pay full price for a shared AI plan.

Anthropic's Claude for Nonprofits offers its Team and Enterprise plans at nonprofit rates, and the deepest discounts go to nonprofits in low- and middle-income countries. On the Team plan, which covers organizations purchasing 2-150 seats, the Nonprofit standard price is $8 per user per month. The Nonprofit access price, for nonprofits based in low- or middle-income countries, is $3 per user per month. Those prices exclude applicable tax, usage limits apply, and Anthropic can change prices and plans at its discretion. Organizations with up to 150 seats start by verifying nonprofit status with Goodstack, while larger ones can get help from Anthropic's team.